**Which usage and cost reports are Legacy**

Four report endpoints for token usage and cost carry the Legacy tag in the beta organization Analytics API on the Claude platform. Two cover tokens, `usage_report` and `user_usage_report`, and two cover cost in USD, `cost_report` and `user_cost_report`. Each name follows the prefix `/v1/organizations/analytics/`.

The endpoint that breaks cost out by dimension is outside that group and appears without the tag:

```
GET /v1/organizations/analytics/cost
```

That unlabeled cost endpoint is Get Cost By Dimension.